# The snapshot behind a shared Claude chat

When a Claude user shares a chat with specific people by inviting their email addresses, the recipients don't join the live conversation. Claude captures a snapshot, meaning a copy of the chat as it stood at the moment of sharing, and that is what the invited people open.

The snapshot holds every message up to that point, artifacts included, and it names the person who shared it. Two kinds of content are held back. Files attached to the chat stay hidden unless the sharing was done within the sharer's organization. Raw data from connectors or MCP tool calls is also left out, so recipients read only Claude's final responses.

Because the snapshot is fixed, later messages don't appear in it automatically. A sharer who keeps chatting and wants recipients to see the new material opens the share dialog and clicks "Update shared chat." The current state of the chat then replaces the old snapshot for everyone who has access.

Recipients can read the snapshot and do nothing more with it. Replying, continuing the conversation, copying it into their own account and downloading files from it are all unavailable, and the sharer has no way to grant edit access.

Access lasts only as long as the sharer allows it. Removing a name under People with access in the share dialog cuts off one person. Clicking "Turn off" in the same dialog ends sharing altogether, and the link stops working for everyone right away. Deleting the original chat removes the shared snapshot too, and its link no longer works.